**The `it2` CLI and tmux as split-pane prerequisites**

The `it2` CLI is what iTerm2 needs before Claude Code agent teams (experimental) can use it for split-pane mode, which puts each teammate session in its own pane. Install `it2`, then turn on **iTerm2 > Settings > General > Magic > Enable Python API**. If iTerm2 shows a setup prompt for `it2`, choosing **Install it2 now** opens the panes in your iTerm2 window. The alternative is tmux, installed through your system's package manager. Set up whichever one you'll run Claude Code in.